**The IT admin's role before a Claude Enterprise domain claim deadline**

The IT admin is the contact for a user whose personal Claude account has been claimed by an organization on Claude Enterprise and who is not yet in the company's identity provider (IdP). That user should ask the IT admin to make sure they are added before the claim deadline. The deadline arrives in an email and an in-product notification, and it is at least 30 days from the date the admin initiates the claim. Without an IdP entry, the user can't sign in to the Enterprise workspace after migration.